The IT developer at a furniture maker already runs a small gatekeeper service that replies with the plain words "OK" or "BLOCK". The company now wants that service to decide which employee requests reach Claude.

Inference hooks, available only to Claude Enterprise organizations, fit this job: Anthropic calls an HTTPS service that the organization runs, called an AI security server, and acts on its verdict. The plain words have to become JSON, sent with HTTP 200 for both outcomes. The required `action` field carries the decision.

```json
{"action": "allow"}
```

That body lets inference, or a checked file, proceed. A rejection uses `deny` and may add `deny_reason` and `reference_id`:

```json
{
  "action": "deny",
  "deny_reason": "This request matches a blocked rule.",
  "reference_id": "scan_01HXPT4R9V"
}
```